**`upstream.allowed_ips` replaces the default; it does not extend it**

`upstream.allowed_ips` lists the address ranges that routes of a Claude Enterprise MCP tunnel may use. By default the allowed ranges are the RFC 1918 private ranges. Once you supply a list, it takes the place of that default, so the ranges used by your other MCP servers have to appear in it too. For a new route with an address outside what is allowed, add the narrowest range that covers the address.